A co-op student is asked to check whether a choice among conveyor designs holds up when priorities shift. She starts listing every combination of percentages that adds to 100, including ones where cost counts for almost nothing, and wonders whether all of them have to be tested.

They do not, according to the trade-study-report skill in the Claude for Manufacturing plugin. For the sensitivity analysis of a trade study, the step that varies the criterion weights to test the ranking, the skill tells Claude to vary them across a plausible range. It defines that as "the range a reasonable reviewer would actually consider" and sets aside "the full space of every mathematically possible combination." The concern is that another reasonable person might have picked somewhat different weights, such as 28 and 27 in place of 30% and 25%. The ranking is recomputed at each weighting within that range.